No answer given during setup is permanent, since each one can be revised afterward. The answers capture a legal team's house conventions, its risk calibration and the way its practice runs, and they are stored in a plain-text file that gets read on every use. This is the account of itself that the employment-legal plugin, in the anthropics/claude-for-legal repository, offers users in the orientation of its cold-start-interview setup skill.